A drone-mapping company's flight-log analyzer is written in Rust, and its author assumes that reaching Claude through the company's AWS account means hand-writing request signing. The Rust SDK already has a beta client for Claude Platform on AWS, `aws::Client`, which handles AWS Signature Version 4 (SigV4) signing. It comes with the crate's `aws` feature, installed alongside `tokio`:

```bash
cargo add anthropic --features aws
cargo add tokio --features macros,rt-multi-thread
```

Three explicit authentication options exist in Rust. `Auth::ApiKey` sends a key as an `Authorization: Bearer` header. `Auth::provider()` together with `aws_credential_types::Credentials` signs with an access key and a secret key. `Auth::Profile` signs with a named AWS profile. The region is set with `.region()`. An analyzer running on an engineer's workstation with a configured profile would use `Auth::Profile` and set the workspace's region.